**I coach a few students and mostly work with puzzles, not whole games. I heard Claude's Chess Analysis plugin can take those too, up to a dozen at once. True?**

That's correct. Reviewing a complete, finished game is the main use of Chess Analysis, a plugin in the Claude marketplace, but its listing says that individual chess positions or puzzles work as well. The stated limit is up to twelve positions or puzzles in one PDF. A set of twelve puzzles therefore fits within a single PDF, while a thirteenth would go past the number that the Chess Analysis listing gives for one document.